**Workflow parallelism and memory in Claude Code**

Every agent running in a Claude Code workflow keeps its transcript in Claude Code's memory, so running more agents simultaneously costs more memory. You control that trade-off with the environment variable `CLAUDE_CODE_WORKFLOW_MAX_CONCURRENT_AGENTS`, supported from v2.1.269, which fixes the number of agents a single run executes at once. To hold a run to four:

```bash
export CLAUDE_CODE_WORKFLOW_MAX_CONCURRENT_AGENTS="4"
```

The lowest accepted value is `1` and the highest is `256`. Entering `300`, or a value not written in plain digits, leaves the default concurrency unchanged.